An agent should add to its transcript and never alter past turns when it replays thinking blocks. Instead of editing, it can use server-side context editing, summary-only compaction, mid-conversation `role: "system"` or tool-change messages, and turn-scoped `clear_at` reminders that stay undeleted. This matters for all accounts on Claude Fable 5.2, Claude Mythos 5.2, Claude Opus 5.6 and Claude Sonnet 5.6, and with preserved thinking on Claude Fable 5.1, Claude Mythos 5.1, Claude Opus 5.5, Claude Sonnet 5.5 and Claude Haiku 5.5. Otherwise the Claude API returns a 400, `Invalid signature in thinking block ... bound to a different conversation`.